**Two ways to retry with a fallback credit token: who picks?**

*Experienced with the Claude API, new to this beta. After a refusal, do I send the same body again with the token, or include what the first model already produced?*

Both forms exist in the fallback credit beta. One resends the original request body with the token. The other appends the refusal's assistant content, so the fallback model continues the partial response.

Server tools take the choice away. If they ran before the refusal, you must continue the partial response, and a plain resend gets:

```text
fallback_credit_token: this token must be redeemed by continuing the partial response (append the assistant content from the refusal)
```

If that request also set an output format or forced a tool, neither form redeems the token.